Strict mode, enabled with `strict: true` on a Claude API tool, addresses two ways a tool call can break an agent. With it off, a model such as `claude-opus-5-6` might send an incompatible type, `"2"` in place of `2` for example, or leave out a required field. Either mistake can break the function and raise a runtime error. Reliable agentic systems require guaranteed schema conformance, and strict tool use supplies type-safe parameters when the stop reason is `tool_use`.